**Q: I'm writing a conditional around a Bedrock memory store's description in Terraform. If nobody filled it in, it comes back null, yes?**

No. In the `anthropic_beta_bedrock_memory_store` data source of the Anthropic Terraform provider (public beta), `description` is an empty string when unset, so your conditional should compare against `""`. The attribute holds free text about what the store contains.

Two other read-only attributes also describe the memory store, which is a named container for agent memories on Amazon Bedrock. `name` is the store's human-readable name. `metadata` is a Map of String holding key-value pairs for your own use.